The tools lead at a small game studio keeps the team's Claude Code plugins in a Git repository that also holds big art files. Each time a teammate adds the plugin collection or refreshes it, those large files come down as well, though nobody needs them to use the plugins.

The fix is an option that Claude Code 2.1.153 added for plugin marketplace sources. A marketplace is a collection that plugins are installed from, and its source says where it is fetched. Sources of type `github` or `git` can carry the `skipLfs` option, which skips Git LFS downloads.

The option covers both moments that bothered the team: the initial clone of the marketplace and later updates to it. If the art files are stored through Git LFS, the lead sets `skipLfs` on the studio's marketplace source, and Claude Code skips those downloads.